Finance asked Olu, a controller at a consulting firm, for Claude usage per person for the first quarter. His first pull ended on March 31 and silently missed that last day.

The cause is `ending_date` on List User Activity (`GET /v1/organizations/analytics/users`), in the Claude API's beta organization analytics API. It marks the exclusive end of a range, so covering March 31 means sending April 1:

```http
GET /v1/organizations/analytics/users?starting_date=2026-01-01&ending_date=2026-04-01
```

The parameter is valid only alongside `starting_date`. It can be no later than today and no more than 366 days after `starting_date`. If Olu leaves it out, it defaults to today; that default is fixed when the first page is served and reused for every later page of the same pagination sequence. Access requires a Claude Enterprise plan and an API key with the `read:analytics` scope.